**Decision guide: matching a developer's question to Anthropic's Vertex AI webinar on Claude Code**

Anthropic's claude.com site hosts an on-demand technical webinar titled "Ship Code Faster with Claude Code on Vertex AI." It covers Claude Code's capabilities and its setup on Vertex AI, part of Google Cloud. A developer can judge whether to watch it by comparing their own question with the goals the webinar sets out.

*If the question is how Claude Code fits daily work,* the webinar aims to explain Claude Code's core capabilities and map them to real development workflows. Its live demonstrations, in which Claude Code handles real coding tasks from start to finish, are meant to let viewers start building with confidence on Vertex AI.

*If the question concerns architecture,* the webinar promises clarity on feature availability between Claude Code and Vertex AI. The stated purpose is that developers can make architecture decisions "without ambiguity."

*If the question is about authentication or configuration,* the part on getting up and running applies. It addresses how authenticating with OAuth differs from authenticating with an API key, how environment variables behave from one session to another, and how silent authentication conflicts can be avoided.

*If the question is about recommended habits,* the webinar teaches best practices for building with Claude Code on Google Cloud.

*If the question is one that other developers also ask,* it may be among the top developer community questions about building with Claude on Vertex AI, some of which the webinar answers.